Tests that exercise auth flows, input validation or transport security help the Model Context Protocol (MCP) ecosystem by catching regressions. Even so, a SEP author preparing a conformance scenario owes no separate set of security checks. The security coverage that is required extends only as far as the MUSTs in the SEP being tested. That limit is stated in SEP-2484, the Process SEP created on 2026-03-27 that made conformance tests a condition for in-scope Standards Track SEPs to reach `Final`.